A merchant who wants to learn what is costing a Wix Stores shop its sales can have the shop's URL audited by a plugin for Claude. The plugin offered for that purpose appears among the Claude marketplace's plugin listings at claude.com/marketplace/plugins, where it carries an "Add to Claude" link. It is titled WiX Stores Sales & CRO - Automations.app.